**Q: How many skills ship with the Brand Voice plugin, and what are they called?**

The Brand Voice plugin in the Claude marketplace includes three skills: brand-voice-enforcement, discover-brand and guideline-generation. Each covers a different part of the work. The discover-brand skill orchestrates autonomous discovery of brand materials across enterprise platforms. The guideline-generation skill builds brand voice guidelines from source materials. The brand-voice-enforcement skill applies brand guidelines to content creation. The plugin's commands and agents are listed separately from these skills.